**Final messages from my Claude Fable 5.1 agent often read "let me know when you want me to rerun the tests." Which prompt wording goes after that habit?**

Both recommended finish-the-task system prompt blocks do. The autonomy block has Claude Fable 5.1 inspect its own ending:

```text
Before ending your turn, check your last paragraph. If it is a plan, an analysis, a question, a list of next steps, or a promise about work you have not done ('I'll…', 'let me know when…'), do that work now with tool calls.
```

The "Delivering work" block reinforces this by calling a decided step "something to run, not to announce." The autonomy block also rules out a long context or session as grounds for stopping. A turn ends for two reasons only: the task is complete, or the model is blocked on input that only the user can provide.